Making AI agents last, and making them usable by an entire business without help from the one person who originally used them, may call for a dedicated process, according to Cyera's Joe Tustin. As the Principal Technologist for Applied AI described it in a Claude customer Q&A, the step has to be earned and relies on traditional software engineering gates. He offered it as a possibility and called it graduation.